Priya has finished a first working MCP server for her bakery's ordering system, and she wonders what else a server can offer beyond the basics before she hands it to the shop staff. A survey of those extras is in `server-capabilities.md`, a reference file of the `build-mcp-server` skill in the `mcp-server-dev` plugin of the GitHub repository anthropics/claude-plugins-official.

The file covers features beyond the three core primitives: `instructions` (hints placed in Claude's system prompt), sampling (delegating LLM calls to the host), roots (asking which directories the user approved), logging, progress notifications for long-running tools, cancellation, and completion (autocomplete for prompt arguments). It says that most of these are optional and that a few are near-free wins, so Priya does not need all seven and can pick the ones that her ordering tools would use.